**Is there any downside to piling on every skill, MCP server and instruction I can find? More context should only make Claude Code smarter, surely.**

There is a downside. Every feature you add to Claude Code consumes some of Claude's context, the material it works from during a session. Too much can fill up your context window.

Running out of room isn't the only problem. The extra material can also add noise that makes Claude less effective: skills may not trigger correctly, or Claude may lose track of your conventions. Each feature has its own loading strategy and context cost, so weigh that cost against what the feature does for you before adding it.